To get a particular angle on a question, naming that angle is often more effective than giving the AI a persona. Anthropic's November 10, 2025 article "Best practices for prompt engineering for 2026" illustrates the point with "Analyze this investment portfolio, focusing on risk tolerance and long-term growth potential", a prompt that assigns no role. A persona might still be useful for keeping tone consistent over many outputs, for an application that requires one, or for framing a complex topic with domain expertise. Those are the article's cases for role prompting.